Asha builds internal tools at a logistics firm, and her team gets AWS access from a script that prints temporary credentials to the screen and never writes them into `~/.aws`. Before each Claude Code session on Amazon Bedrock she has been pasting them into place by hand.

Claude Code's `awsCredentialExport` setting removes that step. It holds a shell command line, as a string, and Claude Code runs that command and reads the AWS credentials it prints as JSON. Claude Code can then call Amazon Bedrock with credentials that do not live in the `.aws` directory.

```json
{
  "awsCredentialExport": "/bin/generate_aws_grant.sh"
}
```

The key is valid in any settings file: user (`~/.claude/settings.json`), project (`.claude/settings.json`), local (`.claude/settings.local.json`) or managed. By default it is unset, and Claude Code then falls back on the ambient AWS credential chain.